"Already connected to a different organization" is a console error that can appear when you enter a Claude Tag pairing code, the code obtained by sending `@Claude connect` in Slack. It means the Slack workspace is already paired to another Claude organization, so the console doesn't accept the code. That other organization is often a trial org.